**Q: Porting a script that uses Python's `client.organization.workspaces.rate_limits`. What's the equivalent in the other Anthropic SDKs?**

That accessor reaches the workspace-level endpoints of the Rate Limits API, the part of the Claude Admin API that reads organization and workspace limits and sets workspace limits. Each SDK nests it under organization, then workspaces:

- **TypeScript:** `client.organization.workspaces.rateLimits`
- **C# and Go:** `client.Organization.Workspaces.RateLimits`
- **Java:** `client.organization().workspaces().rateLimits()`
- **PHP:** `$client->organization->workspaces->rateLimits`
- **Rust:** `client.organization().workspaces().rate_limits()`

Whichever language you move to, the ported script still needs Admin API credentials. A key scoped to a single workspace doesn't work, even though these endpoints deal with workspace limits.